After an application runs a tool that Claude requested through the Messages API, the output has to be tied to the request that produced it. The link is the `id` of the tool use block, copied into a `tool_use_id` field. In the Claude Cookbook's Python loop for traditional tool calling, the function's return value becomes a string first:

```python
tool_use_id = block.id
content = str(result)
{"type": "tool_result", "tool_use_id": tool_use_id, "content": content}
```

The block that packages the ID and the output together is the `tool_result` block.